**Adding vaults to a file that already creates agents and sessions. One namespace for all of Managed Agents, or several?** C# SDK, Claude Managed Agents beta.

Several. Each type sits in the namespace of the resource that it belongs to, and the last segment matches the name under `client.Beta`:

```csharp
using Anthropic.Models.Beta.Agents;       // client.Beta.Agents
using Anthropic.Models.Beta.Environments; // client.Beta.Environments
using Anthropic.Models.Beta.Sessions;     // client.Beta.Sessions
using Anthropic.Models.Beta.Vaults;       // client.Beta.Vaults
```

Creating environments and agents uses the `Environments` and `Agents` namespaces, and starting a session uses `Sessions`. Your new vault code needs `Anthropic.Models.Beta.Vaults`. The pattern tells you where a type lives but not what it is called, so look up exact type names in the SDK repository instead of guessing them.